**What an old dashboard no longer tells you**

Spending and response-time figures gathered while an application ran on Claude Fable 5 describe that model, and prompts tuned back then were written with earlier models in mind. After switching to Claude Fable 5.2, inspect the system prompts, skills and other instructions that were carried across, and record cost and latency again. The effort setting also needs fresh evidence from your own evals, which comes from re-running the effort sweep.